**Seeing how an engineering organization uses Claude Code**

Priyanka runs platform engineering at a logistics company, and every month finance asks her what Claude Code costs and who uses it. So far she has answered with a spreadsheet that team leads fill in by hand.

Claude Code can replace that spreadsheet by exporting telemetry through OpenTelemetry (OTel). The export lets an organization track Claude Code usage, costs, and tool activity. It comes in three forms. Metrics go out as time series data over the standard metrics protocol. Events go out over the logs/events protocol. Distributed traces are a third, optional signal.

Priyanka starts by enabling the export and choosing the metrics and events exporters:

```bash
export CLAUDE_CODE_ENABLE_TELEMETRY=1
export OTEL_METRICS_EXPORTER=otlp
export OTEL_LOGS_EXPORTER=otlp
```

After she also sets an OTLP endpoint, her backend receives the data that her monthly report needs.